The identifier for Claude Sonnet 5.6 depends on the platform that serves the request.

| Platform | Model ID |
| :---- | :---- |
| Claude API | `claude-sonnet-5-6` |
| Microsoft Foundry | `claude-sonnet-5-6` |
| Claude Platform on AWS | `claude-sonnet-5-6` |
| Claude Models on Google Cloud (Google managed) | `claude-sonnet-5-6` |
| Claude Models on Google Cloud (Anthropic managed) | `claude-sonnet-5-6` |
| Amazon Bedrock (bedrock-runtime) | `global.anthropic.claude-sonnet-5-6` |

Only the last row departs from the short form, adding the prefix `global.anthropic.` in front of it.